**Q: People keep asking for higher spend caps in Claude Enterprise, and I'd love a small bot to handle the queue. What should its Enterprise Admin API key be allowed to do?**

Give it both Spend Limits API scopes. With `read:spend_limits`, the bot can see the increase requests that members have made and the spend limit that applies to each member. With `write:spend_limits`, it can approve or deny those requests, and it can set or clear a per-user spend limit.

Both are needed here because the write scope doesn't cover the read endpoints. A dashboard that only displays limits and requests can run on `read:spend_limits` alone.